`events/poll` is the request behind poll delivery in the Model Context Protocol (MCP) Events extension (SEP-3415, created 2026-10-05, for protocol revision `2026-07-28` and later). The client sends the event name, the subscription arguments and a cursor, an opaque server-defined value used for resuming. No subscribe call comes first: a first poll whose cursor is `null` bootstraps the subscription. In this mode the server keeps no state that the protocol requires.